**"Cannot read property of null" when I init Zoom's Component View in React. Cause?**

The container element isn't ready. In the Zoom Meeting SDK Web, Component View is given its container through `zoomAppRoot`, and a call such as `document.getElementById('meeting')` might return null at that moment. The troubleshooting guide in the partner-built Zoom plugin (anthropics/knowledge-work-plugins) recommends attaching a `useRef` to the container div and calling `client.init()` inside `useEffect` once the ref holds the element.

```javascript
const containerRef = useRef<HTMLDivElement>(null);

useEffect(() => {
  if (containerRef.current) {
    client.init({ zoomAppRoot: containerRef.current });
  }
}, []);

return <div ref={containerRef} />;
```